**Photos upload fine, but the gallery page fails**

A home-inspection app stores site photos on a self-hosted Claude Managed Agents server so that an agent can look at them. Uploads succeed, while the screen that lists the photos and the message that shows one to the agent both come back with `400` errors.

On a self-hosted server, the Files API is in preview. Uploading works as it does on the hosted service, with one addition: the `self-hosted-files-2026-12-09` beta. The developer added it to the upload call alone, but the requirement is wider. The server answers `400` whenever a request uploads, lists, reads, downloads or uses a file without the beta. The fix is to send it on each of those requests. In the Python SDK, it goes in the call's `betas` argument:

```python
betas = ["managed-agents-2026-04-01", "self-hosted-files-2026-12-09"]
files = client.beta.files.list(scope_id=session_id, betas=betas)
```